# Worked Example: One Financial State, Three Views

A developer extending the email-agent demo (`anthropics/claude-agent-sdk-demos`) wants to show finances in the chat as a chart, a table and a timeline. The demo's UI State and Components Specification, a TypeScript and React design document, supplies two building blocks. UI State is persistent, structured data representing application state, such as expenses, packages or tasks. Components are React components that render such state in the chat interface.

**One state is enough.** Multiple components are allowed to render the same state differently, so the three views can share a single financial state.

**Defining it.** The state file brings in `UIStateTemplate` from `'../types'`, declares a `FinancialDashboardState` interface with `expenses`, `income`, `categories` and `monthlyTotals`, and exports this configuration:

```typescript
export const config: UIStateTemplate<FinancialDashboardState> = {
  id: "financial_dashboard",
  name: "Financial Dashboard",
  description: "Tracks income, expenses, and financial metrics",
  initialState: {
    expenses: [],
    income: [],
    categories: {},
    monthlyTotals: {}
  }
};
```

The `initialState` value is what the state holds when it is created.

**Changing it.** Suppose an action must add an income entry. `uiState.set<T>(stateId: string, data: T): Promise<void>` takes the entire state, so the action reads the whole object with `get`, builds a new version, and writes all of it back:

```typescript
const state = await uiState.get<FinancialDashboardState>("financial_dashboard");
if (state) {
  await uiState.set<FinancialDashboardState>("financial_dashboard", {
    ...state,
    income: [...state.income, entry]
  });
}
```

**Viewing it.** The chart can plot `monthlyTotals`, the table can list `expenses`, and the timeline can order `income` entries by their `date` field. All three read `financial_dashboard`, and the action above contains no code for any of them.